Anthropic's internal agentic-coding benchmark produced the one measured advisor pairing whose executor consulted often. The executor, which runs the loop, was Claude Opus 5.5 at `high` effort, and it asked its Claude Fable 5.1 advisor about 1.4 times per attempt. The score was 90.1%, or 1.7 points above the executor alone at the same effort, a margin at the edge of run-to-run noise. Each attempt cost $2.92, about 2.1 times as much. That point sits about on Opus 5.5's own effort curve, so the advisor tool (beta) bought about what added effort buys.